A freelance developer named Tomás starts Claude Code with his new plugin loaded and wants to confirm that its skill is actually there. He isn't sure what name to look for, since both the plugin and the skill have names of their own.

In a Claude Code session with a plugin loaded, the skill appears under both names in the form `/<plugin-name>:<skill-name>`. A skill is a `SKILL.md` file that tells Claude when and how to do a task. Tomás built the example plugin `expense-reports`, whose skill lives at `skills/file-expense/SKILL.md` and is named `file-expense`. After he starts the session with

```bash
claude --plugin-dir ./expense-reports
```

the skill appears as `/expense-reports:file-expense`. The part before the colon is the plugin's name, and the part after it is the skill's name.